Kofi runs a two-person bookkeeping practice. He has no formal brand setup, only a proposal deck a designer made last year, and he wants a new client presentation to resemble it without matching shades by eye.

Claude Slides, which builds decks in a conversation with Claude, covers this case. Someone who doesn't have a design system yet can attach a deck or brand file and ask Claude to match its look. Kofi attaches the old proposal and writes, "Make a deck on our year-end services for small retailers, matching the look of the attached deck."

If he expects to make presentations regularly, the longer-term step is to set up a design system in Claude, which lets Claude build in his brand's fonts and colors. Every future deck then starts on brand.